**Reply to a colleague: two stuck sessions on your Python worker**

You wrote about two sessions in Claude Managed Agents (beta, header `managed-agents-2026-04-01`) that appeared frozen on your self-hosted sandbox. Both use your Python worker, the process that claims session work and runs tool calls on your host, but they have different causes.

In the first session, the agent called a tool on the MCP server that your worker wraps, and an error tool result showed up a little more than five minutes later. Your MCP client sets no timeout, so this is the expected timing for Python. The hung call became an error only when it hit the worker's tool call limit, at 325 seconds. Give the MCP client a timeout of its own. Otherwise a backstop is all that stands between a hung call and an error tool result, and that backstop takes 325 seconds in Python and Go and about a minute in TypeScript.

In the second session, the agent called your custom tool `render_invoice`, and the session is now `idle` with stop reason `requires_action`. Look at two things:

1. **Who serves the tool.** Either a worker or a client can serve a custom tool. If neither one serves `render_invoice`, the call does not return and the session stays in this state.
2. **Whether the call needs your approval.** A call waiting on your tool confirmation leaves the session `idle` with the same `requires_action` stop reason, even when the tool is served correctly.

You mentioned that the client which used to handle `render_invoice` was retired last week, so start with the first item.